**Fonts credited in anthropics/skills: which ones, what license?**

The THIRD_PARTY_NOTICES.md file in Anthropic's anthropics/skills GitHub repository lists 27 fonts, all under the SIL Open Font License v1.1. In the file's alphabetical order they are Arsenal SC, Big Shoulders, Boldonse, Bricolage Grotesque, Crimson Pro, DM Mono, Erica One, Geist Mono, Gloock, IBM Plex Mono, Instrument Sans, Italiana, JetBrains Mono, Jura, Libre Baskerville, Lora, National Park, Nothing You Could Do, Outfit, Pixelify Sans, Poiret One, Red Hat Mono, Silkscreen, Smooch Sans, Tektur, Work Sans and Young Serif. Each font has its own copyright line naming the holder and year, such as "Copyright 2020 The JetBrains Mono Project Authors".